Three figures, low / expected / high, describe an operation's setup hours, and three more describe its run minutes per piece, each bound naming its source. Alternative sources of hours (other rungs on the hours ladder) appear alongside with their setup, run and variance against the rung used as the basis, and the causes of variance are named, with assumed plant values tagged. This information fills the Setup h, Run min/pc, Other rungs and Variance drivers columns of the internal sheet in quote-build, a Claude for Manufacturing skill.